**`/goal` needs hooks in Claude Code**

The `/goal` command in Claude Code depends on hooks, so two settings prevent it from running. One is `allowManagedHooksOnly`, the managed setting that restricts execution to hooks an organization deploys: `/goal` can't run while that key is set. The other is `disableAllHooks`, which turns hooks off: `/goal` can't run while hooks are disabled. In the disabled state, the `/hooks` menu also displays a notice in place of your hooks.